MCP Tunnels is a plugin listed in the Claude marketplace at claude.com/marketplace/plugins/mcp-tunnels. Its job is to connect Claude to a private MCP server, and it makes that connection through an Anthropic MCP tunnel. According to its listing, the plugin drives the Docker Compose quickstart for the tunnel end to end, and the listing also links to the plugin's source.